The headline number of an eval hill-climb is the score that gets reported for a Claude-powered app being improved with `/claude-api hillclimb`. It should be recomputed directly from the per-instance values in `results.jsonl`. An aggregate field in a manifest is not trustworthy on its own and should not be passed along as the result. The recomputation belongs in the process as a standing step, so that catching a bad total does not depend on luck.